An admin estimating the cost of monitoring the local Claude Cowork virtual machine has two parties to consider. The endpoint detection and response (EDR) vendor may bill for its sensor and is the one to ask about pricing. Anthropic adds no extra fee while the feature is in beta. That feature is the EDR sensor integration for Cowork on Claude Desktop, offered on Team and Enterprise plans.